**Q: For a TRES gap-fill rule I have to convert the wallet's `belongsTo.id` to an integer first, right?**

Yes. The TRES Finance `createReconciliationGapFillRule` mutation, which creates an automatic rule for filling a reconciliation gap, types `internalAccountId` as `Int!`. For that reason the `tres-recon-gaps` skill in the TRES Finance plugin for Claude Code passes `parseInt(belongsTo.id)`.

```graphql
mutation CreateGapFillRule(
  $name: String!
  $assetId: String!
  $internalAccountId: Int!
  $interval: Interval!
  $startDate: Date!
  $endDate: Date!
) {
  createReconciliationGapFillRule(
    name: $name
    assetId: $assetId
    internalAccountId: $internalAccountId
    interval: $interval
    startDate: $startDate
    endDate: $endDate
  ) {
    success
    message
    ruleId
  }
}
```

All six arguments are required. `interval` is an enum that accepts `DAILY`, `WEEKLY` or `MONTHLY`, `name` and `assetId` are strings, and both dates use the `Date!` type. The mutation returns `success`, `message` and `ruleId`.